Hannah is prototyping a Node command-line tool that answers questions about a repository. During a demo she wants her colleagues to watch the reply form word by word rather than stare at a cursor.

The TypeScript Claude Agent SDK, package `@anthropic-ai/claude-agent-sdk`, supports this through partial message streaming. With `includePartialMessages: true`, the loop also receives messages whose `type` is `"stream_event"`, each holding a raw API event in `event`. She narrows those to `content_block_delta` events with a `text_delta` and writes the text out:

```typescript
import { query } from "@anthropic-ai/claude-agent-sdk";

for await (const message of query({
  prompt: "List the files in my project",
  options: {
    includePartialMessages: true,
    allowedTools: ["Bash", "Read"]
  }
})) {
  if (message.type === "stream_event") {
    const event = message.event;
    if (event.type === "content_block_delta") {
      if (event.delta.type === "text_delta") {
        process.stdout.write(event.delta.text);
      }
    }
  }
}
```

Using `process.stdout.write` puts the chunks out back to back as one running reply.